The `pushMessages()` call that replaces tool results in the Claude PHP SDK's beta tool runner receives two messages. First comes the assistant message, built from `$message->content`. Second comes a user message whose content is `$toolResults`, the array of hand-built `tool_result` blocks. The call belongs behind a check that the turn produced tool calls. On a turn without any, the runner's state has to stay untouched so that the loop exits.

```php
if ($toolResults !== []) {
    $runner->pushMessages(
        ['role' => 'assistant', 'content' => $message->content],
        ['role' => 'user', 'content' => $toolResults],
    );
}
// No tool call: leave state untouched so the loop exits.
```